Threshold-triggered compaction on the Claude API, which summarizes older turns once the conversation reaches a token threshold, puts the delay on one turn: the request that crosses the threshold writes the summary first and waits for it. On-demand compaction, where it is available, avoids this. A separate request sent in the background, while the context still has room, returns the summary, and no turn waits.